To look at how an Indonesian stock is trading now or how it traded in the past, a Claude user needs charts and trading-session data from the Indonesia Stock Exchange. Order book, order queue, running trade and intraday data, together with real-time and historical price charts, are available to Claude through the Invezgo connector, which is listed in the Claude marketplace.